With a named OpenSSH client that isn't Microsoft's, Claude Desktop on Windows can't always ask for a password, one-time code, or key passphrase, for example when the host has a jump host or no working `ssh-keygen.exe` sits beside the client. An SSH key that requires no typing still signs in. Any sign-in that depends on a prompt fails, `ssh.log` records why, and the user sees the card "Ask your IT team about your organization's SSH program".